**Q: We built on the Claude API with on-demand compaction and are evaluating Google Cloud and Anthropic-hosted Foundry. How much model coverage do we lose?**

One model: Claude Mythos Preview. On-demand compaction, the Messages API beta that summarizes a conversation when you send the `compaction` parameter, has an identical model set on Claude Models on Google Cloud (Anthropic managed), Claude Models on Google Cloud (Google managed), and Microsoft Foundry (hosted on Anthropic).

That shared set has 17 models: Claude Fable 5.2, 5.1 and 5; Mythos 5.2, 5.1 and 5; Opus 5.6, 5.5, 5, 4.8, 4.7 and 4.6; Sonnet 5.6, 5.5, 5 and 4.6; and Haiku 5.5. The Claude API supports those 17 plus Claude Mythos Preview. Microsoft Foundry (hosted on Azure) is a separate case with seven models.